Once an Owner hands over a setup token for the correct MCP tunnel in Claude Enterprise, a Helm operator has to put it in the cluster. This arises during an ID fix on an install whose certificate authority (CA) came from setup. Paste the token at the prompt, swapping `mcp-tunnel` for the install's name if it differs:

```bash
kubectl -n mcp-tunnel delete secret tunnel-setup --ignore-not-found
(
  printf 'Setup token: '; read -rs TOKEN; echo
  [ -n "$TOKEN" ] && printf %s "$TOKEN" |
    kubectl -n mcp-tunnel create secret generic tunnel-setup \
      --from-file=setup-token=/dev/stdin
)
```

Success is confirmed by the output `secret/tunnel-setup created`, which names the new Secret, `tunnel-setup`.